Can a client talk to the agent while a call sits at `requires_action`? Yes: in Claude Managed Agents sessions with async tools (beta), the API accepts a message then, and at other times before the session goes idle, apart from a few cases where it rejects one. The pending call is still neither approved nor refused afterward. Open calls stay open and scripts keep going, except after some stops. The event that carries such a message is `user.message`.